**Which kinds of vendors plug into the Claude Compliance API? And if we build security software ourselves, can we get listed?**

Integrations with the Claude Compliance API, which let organizations monitor Claude activity in their existing tools, come from providers in these categories: DLP, SASE, data security, SIEM and security operations, identity, eDiscovery, AI security posture management, and AI observability and telemetry infrastructure.

As for your own product, there is a route in. A security, compliance or IT platform that has built a Compliance API integration can apply to join the integrations program. On the customer side, the API is available to Claude Enterprise plans and Claude Platform customers.